A request in the Canopy project management app passes through several planned layers. UI components consume React Query hooks, and the hooks wrap `api/client.ts`, a typed fetch wrapper that uses the endpoints defined in `@canopy/shared`. On the server, `index.ts` serves as the Lambda entry point and router, handler files cover projects, issues, sprints, boards, comments and search, validation uses schemas imported from `@canopy/shared`, and `lib/db.ts` supplies the DynamoDB client and table helpers. The Canopy build plan in Anthropic's archived riv2025-long-horizon-coding-agent-demo repository sets out this frontend and backend structure.